Site managers at a wind-farm operator want a chat bot with four commands: ask a technician to join Claude, show everyone who has been asked, look up one request, and take a request back. The developer needs to know which calls and permissions sit behind each command.

For a Claude Enterprise organization, the Admin API's invite endpoints match the four commands. Each call needs an Enterprise Admin API key carrying the right scope, which is a named permission on the key.

| Command | Endpoint | Scope |
| --- | --- | --- |
| Create | `POST /v1/organizations/invites` | `write:members` |
| List | `GET /v1/organizations/invites` | `read:members` |
| Get one | `GET /v1/organizations/invites/{invite_id}` | `read:members` |
| Withdraw | `DELETE /v1/organizations/invites/{invite_id}` | `write:members` |

The two lookup commands work with `read:members`, and a read-only `read:org_audit` key can call them too. Creating an invite also needs `write:rbac_groups` when `role` is `managed` or `rbac_group_ids` is non-empty.